**Customers linked through our staging app. Can production bill them?**

*During a pilot, three real customers approved our staging OAuth app for Linked billing. Both apps are in the same Claude organization, so production can use those connections, right?*

It can't. Linked billing, a beta on the Claude API, lets customers pay for your product's Claude usage through their own Claude organization, and each customer's connection works only with the OAuth app that the customer linked. Sharing an organization doesn't change this, because every app has its own connections. Those three connections work with the staging app and no other.

Pick one production app, send customers to link that one, and keep Linked billing on it for as long as your product offers the feature.